**Q: How do I see my message batches from Go? I assumed I'd get back a slice of batches.**

The method is `client.Messages.Batches.List`, but its result is a page rather than a plain slice. In the Anthropic Go SDK, the call sends GET /v1/messages/batches and returns `(*pagination.Page[anthropic.MessageBatch], error)`. `pagination.Page` is a generic type, and here its element type is `anthropic.MessageBatch`, the same type that `client.Messages.Batches.New` and `client.Messages.Batches.Get` return pointers to.

The arguments are a `context.Context` and an `anthropic.MessageBatchListParams`. No batch ID is passed.

```go
// params is an anthropic.MessageBatchListParams
page, err := client.Messages.Batches.List(ctx, params)
if err != nil {
	return err
}
// page is a *pagination.Page[anthropic.MessageBatch]
```